The zoom-cobrowse-sdk skill, part of the partner-built Zoom plugin in anthropics/knowledge-work-plugins, routes two Zoom Cobrowse SDK session tasks to specific documents. For debugging session connection issues it names its common-issues guide, its error-code guide and the `session_error` session event. For handling page refreshes it names its auto-reconnection example and the session-recovery part of its session lifecycle guide.